InvokeModel is the only route to async tools on Amazon Bedrock (bedrock-runtime). Async tools are a Claude Messages API feature: the application answers a slow tool call with a `tool_result` block whose `status` is `"running"`, then sends the final result once the work is done. Converse doesn't support the feature. A second restriction concerns location, because async tools on bedrock-runtime are not available in AWS GovCloud. Both limits hold for every model that bedrock-runtime supports for the feature, such as Claude Opus 5.6 or Claude Haiku 5.5.